Ravi manages a climbing gym and has an unusual branded item in mind for members. He has been burned before by mock-ups that looked great and turned out to be impossible to produce, so he wants to know what happens if he asks for something outside the catalogue.

The Merch Maker plugin's listing on the Claude marketplace addresses this case. It says Merch Maker only offers products and designs it can actually make. When a user requests something it does not sell, the reply is a plain answer together with the closest products it does sell. By the listing's account, then, Ravi can ask for his idea directly. If Merch Maker doesn't carry it, he will be told so and shown the nearest alternatives it sells.